Working in a quiet shared office, Priya cannot keep talking into a microphone every time she tests her Claude voice assistant. She wants a repeatable spoken input for the pipeline.

The Claude Cookbook's ElevenLabs voice assistant notebook solves this by synthesizing the user's side of the conversation. It asks ElevenLabs text-to-speech to say a short greeting and collects the audio in memory. In the Python below, `elevenlabs_client` is an `elevenlabs.ElevenLabs` client and `VOICE_ID` is a voice's `voice_id`.

```python
import io

audio = elevenlabs_client.text_to_speech.convert(
    voice_id=VOICE_ID,
    output_format="mp3_44100_128",
    model_id="eleven_v3",
    text="Hello, Claude. ",
)
audio_data = io.BytesIO()
for chunk in audio:
    audio_data.write(chunk)
```

The call returns audio in chunks, so the loop writes each one into the `io.BytesIO()` buffer. That buffer stands in for recorded speech and goes on to the transcription step.